**Q: Bundling a report generator with our eval sounds like it drags in a pile of npm packages. True?**

No. The claude-api skill's lite report builder, `shared/evals/report/build-report-lite.mjs`, is a 15 KB file with no dependencies. By default it ships with the skill and stays out of your repo, so a teammate has to run a `/claude-api` command to extract it before regenerating `report.html`, the eval report. Copying that file into the committed eval directory makes an eval from `/claude-api build-eval` fully self-contained. You run the copy with `node`, passing it `.claude/hillclimb/<flow>/`, the directory holding the evaluated flow's results.